`templates/viewer.html`, the viewer template in Anthropic's algorithmic-art skill (anthropics/skills repository), is divided into fixed and variable sections. Claude is told to keep the fixed ones exactly as shown: the header, the sidebar structure, the Anthropic colors and fonts, the seed controls and the action buttons. Only the variable sections may be replaced. Those are marked in the file's comments and cover the algorithm, the parameters and the UI controls for the parameters.